Tracing a failure in Dagster+ or spotting a trend depends on data from the deployment itself. Claude can reach two such sources, the run logs and Dagster+ Insights, through a plugin in the Claude marketplace. The listing for that plugin, Dagster+ MCP, says it "gives Claude access to run logs and Insights, helping you trace failures and spot trends."